To get a synchronous transcription, the Node.js proxy in the Zoom plugin's scribe skill makes an HTTP POST and proves its identity with a JSON Web Token (JWT) in the header `Authorization: Bearer <token>`. Whether the proxy forwards an uploaded file or a JSON body, the header is the same and so is the destination: Zoom Scribe's transcribe endpoint, `https://api.zoom.us/v2/aiservices/scribe/transcribe`. This proxy is named the Fast Mode Node Example, and its JSON branch sets the header as follows.

```js
method: 'POST',
headers: {
  Authorization: `Bearer ${token}`,
  'Content-Type': 'application/json',
},
```